Claude Science, Anthropic's research app, groups three Python skills under expression and single-cell data, usable if enabled. `cellxgene-census` uses the CZ CELLxGENE Census to filter 125M+ cells by type, tissue or disease and pull expression matrices straight into scanpy or PyTorch. `immgen-database` uses ImmGen to check a gene's expression across mouse immune cell populations. `allen-brain-database` uses the Allen Brain Atlas to query gene expression, connectivity or spatial transcriptomics across mouse and human brain regions.